Each time an employee opens the file preview in a pharmacy chain's plugin browser, the backend pulls that build's zip afresh, in case something inside changed. The developer wonders whether a cache would go stale.

It would not. In the Plugins API, a plugin version's files never change, and every call to `GET /v1/organizations/plugins/{plugin_id}/versions/{version}/content` counts toward the limit on read requests. Download each version once and keep it under its plugin and version IDs.

To notice new builds, watch the plugin's `served_version_id` and `latest_version_id`. Whenever either holds an ID the backend has not seen, call `GET /v1/organizations/plugins/{plugin_id}/versions` and fetch only the versions missing from the cache.

These reads use an Enterprise Admin API key with the `read:plugins` scope. The Plugins API exists for Claude Enterprise organizations only; Claude Console organizations and organizations with HIPAA readiness enabled have no access to it.